**Decision guide: period-end and drill-down reports in TRES Finance**

These rules come from the tres-report-advisor skill, which ships in the TRES Finance plugin for Claude Code and tells Claude which report to recommend. A roll forward shows movement from an opening figure to a closing one.

**Do you need the full reconciliation?** Choose Ledger Reconciliation (`RECONCILIATION_LEDGER`), which compares on-chain data with the books. The skill calls it the most comprehensive reconciliation report, with 57 columns, 7 tabs and 5 check layers.

**Is a simple roll-forward check enough?** Asset Roll Forward (`ASSET_ROLL_FORWARD`) is lighter and faster for that purpose.

**Do you need transaction dates as well as summary movement?** Asset Roll Forward works at summary level only and holds no individual transaction dates. In this case the skill has Claude recommend two exports: Asset Roll Forward for the movement and Transaction Ledger (`BASIC_RAW_TRANSACTIONS`) for the transaction detail.

**Do you want the individual transactions behind an aggregated entry?** First check whether the organization uses rollup rules, which aggregate transactions.

- If it does, Rollup Breakdown (`ROLLUP_BREAKDOWN`) shows the individual transactions behind a rollup entry.
- If it does not aggregate transactions, Rollup Breakdown will be empty or identical to the Transaction Ledger. The report only matters for organizations with rollup rules.